**`FoundryBackend.getBaseUrl()` is gone after my Java upgrade. What replaces it?**

I moved our Claude Java SDK dependency to the release for API version `2026-10-21`, and a line that logs the Foundry endpoint no longer compiles.

**Answer:** That release removes `getBaseUrl()` from `FoundryBackend`. Call `baseUrl()` in its place:

```java
// Before
backend.getBaseUrl();

// After
backend.baseUrl();
```

The method gives you the URL that requests go to. If you set a base URL, you get that one. Otherwise you get the URL built from the Foundry resource. In both cases the returned URL ends in `/anthropic`, so account for that suffix if your code compares the value with another URL or appends to it.